An outdoor clothing brand's e-commerce manager wants to message only part of her list about a new jacket. Before anything goes out, she also wants to know how many people that group contains, since a tiny audience would change her plan.

Audience segments, meaning defined groups of subscribers, answer this. The Attentive MCP server connects an Attentive account to Claude and other AI assistants, and its Claude marketplace listing describes three segment abilities: creating audience segments, updating them, and checking segment sizes before sending. Segments are built from the account's subscriber and product attributes.

She describes the group in plain language, checks its size, and updates the segment if the number is not what she wanted. The attributes she can draw on are the ones in her own Attentive account.